An annotation that appears on the original Claude request may not be applied again when the Anthropic SDK retries with a fallback model after `stop_reason: "refusal"`. The cause is registration order. The resent request travels only through interceptors that come later in the list than the one doing the resending, so an annotating interceptor placed earlier never runs on it. To have it process the fallback request, register it after the refusal-fallback middleware, the SDK's built-in, opt-in handler for declined beta Messages requests.